A streamed refusal from Claude Haiku 5.5 may come back without any retry, even with fallback models configured on the client. Which SDK you use decides the outcome: Python, Go, and PHP retry only ahead of the first output, while Ruby, Java, C#, and TypeScript don't retry it in a stream at all. The reason is that Haiku 5.5 refusals carry no credit token. These rules apply to client-side fallback, the beta SDK middleware for the Messages API, and they are why a streaming app should still read the stop reason.